**Managing Knock resources from the command line**

Workflows, templates and other notification resources in a Knock project can be managed with the Knock CLI (command-line interface). A developer doing that work with Claude can get guidelines for it from the Knock plugin, which is listed in the plugin marketplace on claude.com and provides skills and MCP tools for building notifications. The skill that holds these CLI guidelines is named knock-cli.